**Will a redeployed worker pick up yesterday's progress?**

*Our data-migration agent uses Claude's memory tool, and we replace the worker process every night. I figured my API key ties the memory together. True?*

Continuity comes from your request and your storage, since memory lives entirely in your application. On Claude 4 and later models, Claude writes what it learns during a task into files under `/memories`, then reads those files in later conversations to resume the work.

Two conditions make that resumption work. The new conversation has to send the same `tools` entry:

```json
{"type": "memory_20250818", "name": "memory"}
```

Your handler, the code that executes Claude's memory requests, also has to serve the same store. If tonight's replacement worker connects to the storage that yesterday's worker wrote to, Claude can continue from those files.